`adata.obsm["protein_denoised"]`, the matrix of totalVI-denoised surface protein values, supplies the protein evidence for cell type annotation in the CITE-seq reference of the scvi-tools skill, in Anthropic's Bio-Research plugin. A loop selects every protein whose name contains CD3, CD4, CD8, CD19 or CD14 and prints its mean value in each Leiden cluster.

```python
for i, protein in enumerate(adata.uns["protein_names"]):
    if any(m in protein for m in ['CD3', 'CD4', 'CD8', 'CD19', 'CD14']):
        print(f"{protein}: cluster means")
        for cluster in adata.obs['leiden'].unique():
            mask = adata.obs['leiden'] == cluster
            mean_expr = adata.obsm["protein_denoised"][mask, i].mean()
            print(f"  Cluster {cluster}: {mean_expr:.2f}")
```